**Briefing: Quora's Use of Anthropic's Batches API**

**Customer.** Quora is a user-based question-and-answer platform. Anthropic featured it as a customer in the October 8, 2024 announcement of the Message Batches API, also called the Batches API, which runs groups of Claude queries asynchronously.

**Use case.** According to Anthropic, Quora applied the API to summarization and highlight extraction in order to create new end-user features.

**Quora's account.** Andy Edmonds, Product Manager at Quora, said: "Anthropic's Batches API provides cost savings while also reducing the complexity of running a large number of queries that don't need to be processed in real time." He called it very convenient to submit a batch and download the results within 24 hours, compared with the complexity of running many parallel live queries for the same result. He added: "This frees up time for our engineers to work on more interesting problems."

**How this matches the product's purpose.** Anthropic aims the API at developers who process vast amounts of data where real-time responses aren't necessary, and gives customer feedback analysis and language translation as examples. These developers hand a batch to Anthropic for processing, so they do not have to manage complex queuing systems or worry about rate limits.

**Related benefit.** Anthropic lists "scalability for big data" among the API's advantages. By this it means handling large-scale tasks without infrastructure concerns, including dataset analysis, classification of large datasets and extensive model evaluations.